Connector cards in a low-code app builder show a green tick for each attribute of a third-party service. The developer adding a Claude card has only yes-or-no fields, so both data handling attributes render as identical ticks, and a qualifier has disappeared.

For Claude Platform's Messages API (`/v1/messages`), the two statuses aren't phrased alike:

| Item | Status | Details |
| --- | --- | --- |
| Zero data retention | Eligible (restrictions apply to Covered Models) | Standard API calls for generating Claude responses. |
| HIPAA | Eligible | None given |

A plain tick represents the HIPAA row faithfully, because it has one word and no further details. The zero data retention row needs two extra text fields. One holds the restriction for Covered Models, Anthropic's name for the models that the restriction concerns, and the other holds the description of which calls are meant. The HIPAA card shouldn't borrow either text.